**Can Claude in Chrome delete emails without asking?**

Deleting emails, files, or messages and emptying trash count as permanent deletions, and Claude in Chrome needs your explicit go-ahead for them in every permission mode. The same holds when Claude would change permissions settings, grant an authorization, or put potentially sensitive information into a website. For users on Pro, Max, Ultra, Team, and Enterprise plans, these four categories are the actions requiring explicit permission.